A corporate trainer rotates new hires through several small-group exercises, and the in-house app beside the Zoom meeting keeps showing the previous group's task. The app's maintainer needs a signal for the moment someone moves. The Zoom Apps SDK provides `onBreakoutRoomChange`, an event fired when a user moves between rooms. The Zoom plugin for Claude shows in its breakout room guide how an app listens for it, by passing the event name and a handler function to `zoomSdk.addEventListener`:

```javascript
zoomSdk.addEventListener('onBreakoutRoomChange', async (event) => {
  console.log('Room changed:', event);
});
```

The guide's example lists `onBreakoutRoomChange` among the capabilities passed to `zoomSdk.config()` before it adds the listener. The event matters because each breakout room has its own meeting UUID, so the handler is where the app fetches the new UUID and loads that room's task.